**`501` across the Claude Platform OAuth endpoints**

`501`, arriving without a string `error`, means Anthropic has turned the endpoint off. That reading holds at the pushed authorization request (PAR), token, and revocation endpoints, and none of them should be retried on it. At the revocation endpoint, the next step is to contact Anthropic support or your account team. Refresh requests are handled differently: any status lacking a string `error` on a refresh goes through the separate refresh-failure procedure. Claude Platform OAuth is a Beta Service, so this behavior can change.